**Why does my bucket detach fail with `workspace_policy_violation`?**

*My script calls the Admin API to detach our storage bucket from a workspace and gets `workspace_policy_violation`. What's being violated?*

Check your organization's policy. For Enterprise Frontier Safeguards (EFS, in beta), detaching a customer-owned bucket can return this error when the policy demands either of two things: that workspaces use customer-owned storage, or that Anthropic Human Review stays off.

A typical detach touches both. It sets `safeguards_storage` to type `internal`, and it sets `human_review` to type `enabled`, since Anthropic can refuse a detach that leaves Human Review off. Change the organization's policy first, then send the workspace update again.